Each of the five steps in Thinh Le's Harness Loop plugin for AI coding agents has its own skill. UI design, the first step, is handled by `harness-ui-design`; technical design comes second with `harness-tech-design`. Writing the implementation, third, uses `harness-write`. The fourth step, review, belongs to `harness-review`, and verification closes the loop at step five through `harness-verify`.